In January 2027, a grocery chain's budgeting service has to collect what each cost code spent on Claude during December 2026, counting claude.ai projects together with chats and Claude Code and Cowork sessions outside them.

The Usage and Cost Analytics API returns this when grouped by `tags.claude_apps[cost_code]`, a beta report for eligible Claude Enterprise organizations. Set `ANTHROPIC_API_KEY` to the Analytics API key, then use the Python SDK:

```python
import anthropic

client = anthropic.Anthropic()

rows = client.beta.organization.analytics.cost.list(
    starting_at="2026-12-01T00:00:00Z",
    ending_at="2027-01-01T00:00:00Z",
    group_by=["tags.claude_apps[cost_code]"],
    limit=1000,
)

for row in rows:
    cost_code = (row.group.tags or {}).get("claude_apps", {}).get("cost_code")
    print(cost_code, row.cost.amount, "cents")
```

The chained lookups pull each row's tag value out of its group and tolerate the row for usage with no value. The figure in `row.cost.amount` is in cents. A chain with a different tag key puts it in place of `cost_code` and leaves `claude_apps` unchanged.